When a request to update an API key fails in the Claude API, the failure may be one of the general HTTP errors that any method can return, or it may be one of the codes listed for this endpoint, for example `sandbox_egress_restricted`. To read such a code, look in the response body under `error`, then `details`, then `error_code`. For Update API Key (`POST /v1/organizations/api_keys/{api_key_id}`), the full field path is `error.details.error_code`.